**Update RBAC Group (Claude organization API)**

`POST /v1/organizations/rbac_groups/{rbac_group_id}` is the Update RBAC Group endpoint in the Claude platform's organization API. It changes the name of the RBAC Group, a group of Users in a Claude Enterprise tenant, that `rbac_group_id` identifies. One restriction applies: a group provisioned by an identity provider, which has source type `"scim"`, cannot be modified via the API.

```
POST /v1/organizations/rbac_groups/{rbac_group_id}
```